**Q: We use Claude Code with Bedrock on AWS GovCloud. Long file writes have started appearing bit by bit while they happen. Expected? Can we disable it?**

It's expected. Claude Code 2.1.346, released on December 11, 2026, changed Bedrock on AWS GovCloud to show long file writes as they're made. The change applies where `ANTHROPIC_BEDROCK_BASE_URL` names the GovCloud host, so check that variable if some of your machines behave differently from others. To turn the behavior off, set this:

```
CLAUDE_CODE_ENABLE_FINE_GRAINED_TOOL_STREAMING=0
```

With the variable at `0`, Claude Code doesn't show those long writes as they're made.